**The is-this-a-problem skill and Slack replies**

`is-this-a-problem` is a skill in the product-legal plugin of Anthropic's claude-for-legal repository on GitHub. It gives a fast answer to a quick legal question, sorting it as fine, needs a look, or hold. Its output format names Slack as the common case, so the reply templates are written for Slack messages. The skill classifies these Slack triage replies as internal legal advice, even though each one is brief.